The head of a modelling team wants to know what her spreadsheet and valuation must contain before anyone starts writing up the stock.

For Anthropic's initiating-coverage skill (equity-research plugin, anthropics/financial-services repository), the answer is the input verification run before Task 5, Report Assembly. The Task 2 financial model must exist and open. It needs 5-year projections and three scenarios: Bull, Base and Bear. The Task 3 valuation analysis must be complete, with a price target determined and a recommendation set to BUY, HOLD or SELL. Both the DCF (discounted cash flow analysis) and the comps (comparable companies analysis) must be finished. Task 5 extracts its tables from the model and adapts its valuation text from Task 3, so it depends on both. If any check fails, the skill says to stop and complete the missing task first.